**Five questions about allowing and denying tool calls in Claude Managed Agents (beta)**

*What does the agent see after I refuse a call?*
A refusal is a `user.tool_confirmation` event with `result` set to `"deny"`. The tool does not run, and the agent gets a tool result stating that the call was rejected, together with the text you put in `deny_message`.

*Who executes a call once I allow it?*
Allowed tools run. Custom tools are the case that needs your code: your application runs an allowed custom tool itself and sends the result. The session continues after you have resolved every blocking call.

*The `auto` policy denied a call that I consider harmless. Can I approve it?*
You cannot. Under `auto` the server evaluates each call, and its denials are beyond the client's reach. The API returns a 400 error for a `user.tool_confirmation` that targets any event whose `evaluated_permission` (the recorded outcome of the permission check) is something other than `ask`.

*Is code required to answer a waiting call?*
A person at a terminal can use `ant beta:sessions connect`. The command displays the call that is waiting and sends the `user.tool_confirmation` event when you choose to allow or deny it.

*Does a policy on a custom tool stop that tool from running?*
It does so only if your application cooperates, because your application is what runs custom tools. Code that ignores each call's outcome can execute calls that were denied or are still awaiting approval, so add the check before setting the policy. Older tool runners and environment workers can also run denied calls, which is why you should update to the latest SDK version first.